**Does the Zoom plugin for Claude have anything that tells me which OAuth permissions the webinar endpoints need?**

Yes. The Zoom plugin, which lives at `partner-built/zoom-plugin` in Anthropic's knowledge-work-plugins GitHub repository, ships a granular OAuth scopes reference at `skills/oauth/references/granular-scopes.md`. A scope is the named permission string an app is granted through OAuth. The file names https://developers.zoom.us/docs/integrations/oauth-scopes-granular/ as where its content comes from. Under the Zoom Meeting heading it has a Webinars table with two columns, API Endpoint and Granular Scopes, pairing each Zoom webinar endpoint with the scopes listed for it. For instance, the row for "Get a webinar" shows `webinar:read:webinar` and `webinar:read:webinar:admin`, and a second row for that endpoint shows `webinar:read:webinar:master`.